**Q: What do I need in place before my first Claude Tag API call? Can I just make the key myself?**

Two things have to exist first for the Claude Tag API, the beta that lets Claude Enterprise organizations configure Claude in Slack.

One is a Slack connection: Claude Tag must already be set up with at least one Slack workspace or Enterprise Grid.

The other is an Enterprise Admin API key. Your organization's primary owner creates it, so ask that person unless it is you. Request the `read:claude_tag` scope, and add `write:claude_tag` if you will make changes. A script that sets up channels needs both scopes.

Requests also need the beta header value `experimental-claude-tag-2026-10-21`, which the SDK and the `ant` CLI supply.